A network administrator at a logistics company has been asked by her manager whether the team could add a Zscaler-related plugin to Claude, and whether Anthropic has put any mark of review on it. She wants an answer she can give in one line at the next meeting.

The Claude marketplace on claude.com has an entry that fits. Zscaler MCP Server is listed there as a plugin, at https://claude.com/marketplace/plugins/zscaler-mcp-server, and the listing carries the label "Anthropic verified". That label is the mark her manager asked about.

To confirm it, she opens that address and reads the label shown with the name Zscaler MCP Server. The same listing has a "Plugin source" entry with a "View source" link, which she can follow to look at the plugin's source. Her one-line answer is that Zscaler MCP Server is in the Claude marketplace and is marked "Anthropic verified".